`ANTHROPIC_API_KEY` is an environment variable that `ant`, the Claude Platform command-line tool, reads to authenticate with an API key. It is one of several credential sources the CLI supports, alongside the browser sign-in performed by `ant auth login`. The key itself comes from the Claude Console, at https://platform.claude.com/keys/api-keys.

```bash
export ANTHROPIC_API_KEY=sk-ant-api03-...
ant models list
```